**Decision Guide: Legal Authority in a claude-for-legal Vendor Review Memo**

These questions follow the instructions that the vendor-agreement-review skill, in the commercial-legal plugin of Anthropic's claude-for-legal repository, gives Claude when a memo rests on legal rules.

**Does the deal's law match the playbook's?** The playbook is the team's set of contract positions, and the positions applied reflect the jurisdiction under `Governing law and venue` in the plugin's CLAUDE.md. Legal rules and enforceability vary materially by jurisdiction. If the deal involves a different governing law or a choice-of-law question, the memo flags it, since the analysis may not transfer as written.

**Did the configured legal research tool return few or no results for a rule the memo needs?** Examples are enforceability of a limitation clause, indemnity scope and governing-law choice. If so, the "No silent supplement" rule applies: report what was found and stop, without filling the gap from web search or model knowledge unasked. Claude is to state the result count and the tool, then offer four paths:

1. Broaden the search query.
2. Try a different research tool.
3. Search the web, with results tagged `[web search — verify]` and checked against a primary source before anyone relies on them.
4. Flag the point as unverified and stop.

Whether to accept lower-confidence sources is a lawyer's decision.

**Where did each cited statute, regulation or case come from?**

| Origin | Tag |
|---|---|
| Legal research connector | `[Westlaw]`, `[statute / regulator site]`, or the MCP tool name |
| Web search | `[web search — verify]` |
| Recalled from training data | `[model knowledge — verify]` |
| Counterparty draft or house files | `[user provided]` |

Anything tagged `verify` carries higher fabrication risk and is checked first. The tags are never stripped or collapsed.